A token tally for a Claude API application leaves out two things a cost profile needs. It cannot tell whether requests were charged above the standard rate, and it cannot tell how much was paid for refused responses, some of which are billed. To close the first gap, search the request code for `speed`, `inference_geo` or another premium-billed parameter and take rates from Anthropic's Pricing page. To close the second, give responses ending in `stop_reason: "refusal"` their own line item if their share is meaningful.